**My logging prints something like `{"type": "xhigh"}` where I expected the word xhigh after updating a Claude Managed Agents agent. Did the API reject my format and substitute its own?**

Nothing was rejected. The `effort` field in an agent's `model` object can be sent as a level string or as an object, and both are accepted:

```json
{"id": "claude-opus-5-6", "effort": "xhigh"}
```

```json
{"id": "claude-opus-5-6", "effort": {"type": "xhigh"}}
```

Whichever you send, the response to an agent create or update echoes `effort` in object form. To log the plain level name, read the `type` key of the returned object. You can keep sending the string.